**Getting the reply text out of a successful batch item (C#)**

*Okay, I'm looping over my batch results and I can print the IDs, but where's the actual text Claude wrote? I expected a plain string somewhere on the item.*

The text lives in the content blocks of a message, which you reach after picking the success case. With the Message Batches API in the Anthropic C# SDK, call `item.Result.TryPickSucceeded(out var ok)`, take each block's `Value` from `ok.Message.Content`, keep the `TextBlock` instances, and read `Text`.

```csharp
await foreach (var item in client.Messages.Batches.ResultsStreaming(batch.ID))
{
    if (item.Result.TryPickSucceeded(out var ok))
    {
        foreach (var text in ok.Message.Content.Select(b => b.Value).OfType<TextBlock>())
        {
            Console.WriteLine($"{item.CustomID}: {text.Text}");
        }
    }
}
```

`Select` and `OfType` are LINQ methods, so include `using System.Linq;` in the file.